**Measuring whether the right passages come back**

A developer building question answering over a museum's collection notes suspects that bad answers start with bad search results, but he only tracks whether final answers look right. The Claude Cookbook guide "Retrieval augmented generation" (July 2, 2024) fits his need because it measures the retrieval pipeline separately from end-to-end performance.

For its Level 3 pipeline, summary indexing plus re-ranking with Claude, the recorded run reported:

- Average precision (share of retrieved items that are relevant): 0.4367
- Average recall (share of relevant items retrieved): 0.6933
- Average F1 (precision and recall combined): 0.5359
- Average Mean Reciprocal Rank, or MRR (how high the first relevant item ranks): 0.865

Basic RAG scored 0.43, 0.66, 0.52 and 0.74 on those metrics, so MRR gained the most. The run had Claude 3 Haiku generating and Claude 3.5 Sonnet judging, and he should expect different absolute values on current models.